Two colleagues at a subscription business want a profile of customer data, but one queries the company's warehouse and the other has only an exported spreadsheet. The `/explore-data` skill in the data plugin of anthropics/knowledge-work-plugins handles both. When a data warehouse MCP server is connected (the link that lets Claude query a warehouse such as Snowflake, Databricks or BigQuery directly), the skill tells Claude to resolve the table name, handling schema prefixes and suggesting matches if the name is ambiguous. Claude then queries table metadata, meaning column names, types and descriptions if available, and runs profiling queries against the live data. When a CSV, Excel, Parquet or JSON file is provided instead, the skill tells Claude to read the file, load it into a working dataset and infer the column types from the data itself.